**Is there a way to ask Claude about the news using NOS articles?**

Yes. NOS is a connector listed in the Claude marketplace at claude.com/marketplace/plugins/nos, and its purpose is viewing the latest news. According to the listing, you can put your news questions to Claude and receive answers based on the best of nos.nl. The English description reads: "Stay up to date with the NOS connector in Claude. Easily ask your news questions and get answers based on the best of nos.nl." The marketplace page has an "Add to Claude" link for the connector.